**A capture handed over by another company**

Suppose an engineer receives a recorded Claude API conversation from a different organization and resends it with their own credentials to see why preserved `thinking` blocks are lost. The blocks do get dropped, yet no diagnosis comes with the drop, and it reveals nothing about how the original harness treats history. The test becomes informative only when the replay runs under the organization that generated the conversation, so it needs an API key from that organization.